Two pricing tiers are planned for a podcast-transcript search tool built on Claude Sonnet 5.5: a basic tier that runs wherever capacity is best, and a premium tier processed only in the US. The founder needs to know how much more the premium tier costs to serve.

On the Claude API, the `inference_geo` request parameter separates the two tiers. With `"global"`, inference may run in any available geography and standard pricing applies. With `"us"`, inference stays on US-based infrastructure, and Claude 4.6 and later models charge 1.1x the standard rate.

No token category is exempt. Input tokens, output tokens, cache writes and cache reads each take the 1.1x multiplier, so a workload that costs $200 on global routing costs $220 as US-only, whatever its mix of tokens. The response's `usage.inference_geo` field shows where each request ran.